**Choosing between `organization` and `rbac_groups`**

Claude Code managed settings run in one of two modes, identified by the types `"organization"` and `"rbac_groups"`. A Claude Enterprise organization picks one through the beta Claude Code Managed Settings API by wrapping the type in an object, not by sending a bare string. That object goes in the body of `POST /v1/organizations/claude_code/managed_settings/configuration` under the optional `mode` parameter, as in this body that selects organization mode:

```json
{"mode": {"type": "organization"}}
```